**Where an awarded supplier's lead time ends up**

A supplier's lead time, such as "5 working days from receipt of parts" in the Claude for Manufacturing plugin's black oxide sample, goes into the quote's date check once the bid is awarded. It arrives on a sourced outside-processing line, the summary of the awarded bid that `supplier-quote-request` emits for sourcing events triggered by a quote. The same line is cited on the internal sheet. Both the citation and the entry of the lead time into the date check are done by the plugin's `quote-build` skill.